**Q:** Some responses begin noticeably later than others since we enabled `fallbacks` on the Claude Messages API. They tend to be the ones another model answered. What explains the delay?

**A:** You're seeing the declined attempt. Server-side fallback (beta) runs the requested model first, and if a safety classifier declines, the API reruns the request on a fallback model within the same call. When the refusal comes before any output, the time to first byte includes the time spent on that declined attempt.

To confirm the pattern, look for a `fallback_message` entry in `usage.iterations` on the slow responses. Later turns may avoid the delay: for about 1 hour, requests in that conversation can go straight to the fallback model. This is called sticky routing, and it skips an attempt that's likely to be declined.